`slack_channel_id` normally names one Slack channel, such as "C01ABC...", in the Claude Compliance API's Slack activities for Claude Code agents (`GET /v1/compliance/activities`). An empty value widens the meaning to the entire Slack workspace. On `ccr_agent_slack_access_scope_created` the grant covers the whole workspace, on `ccr_agent_slack_access_scope_deleted` the revoked grant covered it, and on `ccr_agent_slack_binding_created` the agent was assigned to it as its dedicated agent.